**What `GET /v1/sessions/{id}/events/stream` echoes back**

`GET /v1/sessions/{id}/events/stream`, the Server-Sent Events stream of a Claude Managed Agents session, returns more than agent and session events. It also echoes events that the client sent: `user.message`, `user.interrupt`, `user.tool_confirmation`, `user.tool_result`, `user.custom_tool_result` and `user.define_outcome`. Two cases produce no echo. One is a `user.interrupt` sent while the session is paused at its budget, which is accepted and ignored. The other is a `user.tool_confirmation` for a call that closed first.